**Q: Why does `content_sha256` seem to show up twice under `precondition` in `anthropic_beta_bedrock_memory`? What value goes where?**

The name is used at two nesting levels. In the Anthropic Terraform provider, `precondition` is the condition that a memory must meet for an update to apply. It has a required nested attribute named `content_sha256`, and that nested attribute, `precondition.content_sha256`, holds an optional string that is also named `content_sha256`.

The inner string is where the hash goes. It is the expected `content_sha256` of the stored memory, written as 64 lowercase hexadecimal characters. Typically you use the value returned by a prior read or list call. Since the server applies no content normalization, you can also compute it locally as the SHA-256 of the UTF-8 content bytes.